**Account types that domain claiming can claim**

Domain claiming, the Claude Enterprise feature that lets admins migrate existing accounts on a verified company domain into their Enterprise workspace, applies to individual accounts only. The eligible types are Free, Pro, and Max. Claiming Claude Team plan accounts is not supported, even when those accounts use email addresses on the verified domain.